Logging which server-executed tool Claude called, and with what input, takes two values from a Claude API response. In the Anthropic Go SDK the tool's name is read as `b.Name` and the unparsed JSON input as `b.JSON.Input.Raw()`, where `b` is a block of `response.Content` that a type switch has matched as `anthropic.ServerToolUseBlock`.

```go
switch b := block.AsAny().(type) {
case anthropic.ServerToolUseBlock:
    name := b.Name
    input := b.JSON.Input.Raw()
    fmt.Println(name, input)
}
```